`nullable` comes from OpenAPI and is not part of JSON Schema. On Claude Opus 5.6 and Claude Sonnet 5.6, including it in a structured outputs schema (for JSON outputs or a strict tool) returns a 400. Put `"null"` in the type list instead:

```json
{"type": ["string", "null"]}
```

Where the field uses `enum`, `const` or `allOf`, write an `anyOf` that places `{"type": "null"}` next to it:

```json
{
  "anyOf": [
    {"type": "string", "enum": ["celsius", "fahrenheit"]},
    {"type": "null"}
  ]
}
```